**Capping spend on scheduled Managed Agents runs**

Limiting the cost of a recurring agent in Claude Managed Agents works run by run: each firing of the schedule gets its own cap, and the total across runs is not what is measured. The cap can be removed with `null` and put back afterwards, which a session's cap does not allow, even though the two share one shape. This setting is the deployment's optional `budget`. A scheduled deployment can likewise attach files, GitHub, memory stores and vaults.